**Q: An MCP server we connect to switched to a different authorization server. It's the same MCP server, so surely our saved client credentials carry over?**

They do not carry over if they were pre-registered or persisted from Dynamic Client Registration. Under the Model Context Protocol (MCP) specification, revision `2026-07-28`, those credentials are tied to the authorization server that issued them, keyed by its `issuer` identifier.

Your client detects the switch through updated protected resource metadata, which indicates the authorization server to use. Once the authorization server changes, the client MUST NOT reuse client credentials from a different authorization server, and it MUST re-register with the new one. The exception is a client ID based on a Client ID Metadata Document, a self-hosted HTTPS URL that needs no re-registration.